**Reply to a colleague: "I saved EFS an hour ago. Can real traffic start?"**

Hi Tomás,

An hour on the clock doesn't settle it. Enterprise Frontier Safeguards (EFS), which is in beta on Claude Platform, has a few settings that lag behind the save, so check these in order.

First, look in the bucket you picked under **Sealed Safety Data storage**. Sealed Safety Data is the encrypted record of prompts, responses, and model reasoning. Send harmless test requests and watch for a new object under `slab/` or `safeguards-data/slab/`. Count 10 minutes from the first one, and send nothing sensitive before that. Until the bucket selection takes effect, this data might be written to Anthropic-managed storage, and a freshly created workspace is no safer in that respect. If a different workspace already writes to the same bucket, new objects prove nothing, so ask our Anthropic account team before going live.

You may hear that an organization with a Legacy Zero Data Retention (ZDR) arrangement can skip this concern. The arrangement alone doesn't prevent the interim storage. The exception is narrower: when an existing workspace on **Legacy ZDR** receives its first bucket, Anthropic keeps no more of its data in the interim than it did on Legacy ZDR.

Second, confirm that the Compliance API is on before any request goes out, and leave it on. A request sent while it is off gets no Transcript, which means nobody on our side can review that request afterward.

Third, if you selected a customer-managed key under **Encryption key** and the workspace was already serving traffic, allow up to a day from the save for the key to take effect. The attachment is permanent even though its effect can be delayed.